The iOS Meeting SDK environment-variables reference in the partner-built Zoom plugin, part of Anthropic's GitHub repository anthropics/knowledge-work-plugins, lists six variables for an iOS app built on the Zoom Meeting SDK:

```
ZOOM_SDK_KEY
ZOOM_SDK_SECRET
ZOOM_MEETING_NUMBER
ZOOM_MEETING_PASSWORD
ZOOM_ROLE
ZOOM_ZAK
```

For each one, the reference states whether it is required, what purpose it serves and where its value is found. The Zoom plugin itself is a Claude plugin for planning, building and debugging Zoom integrations.